A tool's output returns to Claude inside a user message, as an item in a list of content blocks. C# code that builds this manually for the Claude API's beta tool runner writes:

```csharp
var resultMessage = new BetaUserMessageParam
{
    Content = new List<BetaContentBlockParam>
    {
        new BetaToolResultBlockParam(toolUseBlock.ID)
        {
            Content = await getWeatherTool.ExecuteAsync(toolUseBlock, default),
        },
    },
};
```

Here `toolUseBlock` is Claude's tool request, and the item carrying its ID is a `BetaToolResultBlockParam`. The message is passed to `runner.PushMessages(...)` after the assistant turn, and a further user message may follow it in that same call.